A technical program manager is tidying up how her organization records outages: she wants a list of services and assets, standard causes, intake forms with the right fields, and a dashboard for leadership. Her team uses Rootly, and she would like an AI agent to help build this structure. The Rootly MCP server, a connector in the Claude marketplace, lists these tools for catalogs, forms and configuration:

- create_catalog
- create_catalog_entity
- create_cause
- create_custom_field
- create_custom_form
- create_dashboard
- create_environment
- create_form_field
- create_form_field_option
- create_form_set

Judging by the names, the catalog tools fit her list of assets, create_cause fits the standard causes, the form and field tools fit her intake forms, and create_dashboard fits the leadership view.